Managed Agents defines agents without any `thinking` field. The Messages API uses a field of that name to configure or disable Claude's reasoning before an answer, but an agent definition offers no equivalent. Thinking therefore cannot be switched off or configured through such a field in Managed Agents: it is always on, under a configuration that Managed Agents sets. The available adjustment is effort, which is set on the agent's model.